A ranked table of the month's biggest Claude Enterprise spenders is the first screen a furniture maker's CFO wants in a new internal portal. The developer expected to add up and sort raw records by hand.

The cost endpoint of the Usage and Cost Analytics API does that work. Start the range on the first of the month, restrict it to users, and group by actor (the member). For June 2026 in the Python SDK:

```python
import anthropic

client = anthropic.Anthropic()

cost_rows = client.beta.organization.analytics.cost.list(
    starting_at="2026-06-01T00:00:00Z",
    actor_types=["user_actor"],
    group_by=["actor"],
    limit=1000,
)
```

The result is month-to-date spend with one row for each member, highest spend first by default, which is already the order the table needs. The Admin API key must have the `read:analytics` scope, amounts are decimal strings in minor units such as cents, and covering the whole organization means going through every page.